**A URL in Claude's tool call is not ready to use**

Your tool function receives a URL from Claude for a deploy, or an address for a payment. Acting on it directly is the thing to avoid, since tool output that Claude has read may contain attacker-influenced text. Either compare the value with a list maintained by your application, or redesign the tool so that Claude supplies only an ID and your code retrieves the URL, address or payee. Both designs follow the same Claude Platform rule for async tool agents: take a risky step's values from your own records.